Recurring work that a person spots during a session in Claude can become an automation or an AI Agent that continues to run in the cloud. That is the purpose stated on the Claude marketplace page for the plugin called Make, and the automations and AI Agents that it produces are Make automations and Make AI Agents.